At a logistics company, a Windows administrator changed the relaunch window in the Enterprise Admin Console, the console that configures Claude Desktop for his organization. Most machines follow the new value. The warehouse PCs, which sit behind a proxy, keep behaving as though the window were one day.

The cause is their registry policy, which is the managed profile on Windows. It holds only the network proxy keys, which must stay in a managed profile because the console can't set them. A Claude Desktop device whose managed profile contains nothing but those proxy keys ignores the console's `relaunchEnforcementHours` and uses the default of 24 hours. He has two fixes: set both `relaunchEnforcementHours` and `configRecheckIntervalMinutes` in the profile, or add `forceLoginOrgUUID` to the profile, which keeps both keys in the console and limits sign-in to his organization.